Custom rules about what happens after a Claude model declines a request point away from the two beta options, server-side and client-side fallback. The app's own code then sends the request to another model. That second call on the Claude API could mean paying for a cache write again, and the way to avoid the charge is to redeem fallback credit. This approach is known as writing your own retry.